The Model cards page is part of the Claude Platform documentation and is located at https://platform.claude.com/docs/en/resources/overview. It is an index of links to the system cards and model cards that Anthropic publishes as detailed documentation for Claude models. Its entries reach back to the Claude 2 Model Card and run up to the system card for Claude Opus 5.6 and Claude Sonnet 5.6.